Planning a lunchtime workshop, a developer advocate inside an esports tournament platform wants to demo Claude Code in the setups that colleagues really use. So far she has been asking around in chat.

Two dimensions in the Claude Code Analytics API give her measured answers. `terminal_type` names the terminal or environment where Claude Code ran, with values such as `vscode`, `iTerm.app` or `tmux`. `is_remote` is `true` for usage from remote Claude Code sessions and `false` for local ones:

```json
"terminal_type": "vscode",
"is_remote": false,
```

She can fetch a few days from `/v1/organizations/usage_report/claude_code`, one `starting_at` date per request, then group records by these two fields and sum `core_metrics.num_sessions`. The listed terminal values are examples, so the grouping should accept others. The call needs Admin API credentials; keys scoped to a single workspace don't work.